`mcp.private_hostnames` identifies which MCP server hostnames can resolve to a private address on a self-hosted Claude Managed Agents server. Its entries are drawn from `mcp.allowed_hostnames`, the list of exact MCP hosts that the server can connect to. The setting has no default and no environment variable: it is file only, so write it in the server's YAML settings file.